`js-bridge-patterns.md` is an iOS example file in the virtual-agent skill of the Zoom plugin, a partner-built plugin kept in Anthropic's knowledge-work-plugins repository on GitHub. The file collects JavaScript snippets written inside Swift multiline strings, named `exitHandlerScript` and `handoffScript`, that are meant to be injected into web content. Those snippets relay events from the Zoom Campaign SDK page to native iOS code by posting messages through `window.webkit.messageHandlers`. A short URL handling policy closes the file.